Two colleagues at a translation agency are testing instructions for Claude. Ilse's are brand new, while Rafael is revising ones that have been in use for months. Both ask what their results will be compared against.

In the skill-creator skill from Anthropic's claude-plugins-official repository, each test case includes a baseline run with the same prompt, and the baseline depends on context.

When creating a new skill, as Ilse is, the baseline uses no skill at all. It gets the same prompt with no skill path and saves to `without_skill/outputs/`.

When improving an existing skill, as Rafael is, the baseline is the old version. Before editing, Claude snapshots the skill:

```
cp -r <skill-path> <workspace>/skill-snapshot/
```

Claude then points the baseline subagent at that snapshot, and its results are saved to `old_skill/outputs/`.